**Q: Our router starts tasks on Claude Sonnet 5.6 and hands the hard ones to Claude Fable 5.2. Does Fable pick up Sonnet's earlier thinking?**

In that pairing it doesn't. A switch to Claude Fable 5.2 from Claude Sonnet 5.6 drops the reasoning held in the conversation's thinking blocks, and so does a switch from Claude Opus 5.6. The same applies when the destination is Claude Mythos 5.2.

Those two source models are exceptions. Moving to Claude Fable 5.2 or Claude Mythos 5.2 from most models keeps the reasoning, and Claude Fable 5.1 to Claude Fable 5.2 is one such move. Switching between Claude Fable 5.2 and Claude Mythos 5.2 also keeps it.